**Combined constraints on a shared Claude Code plugin dependency**

Several installed Claude Code plugins can each declare a version constraint (a semantic-version range) on the same dependency. When Claude Code installs or updates that dependency from git tags, it looks up the highest tag that satisfies every one of those ranges. As an example, plugin A requires `^2.0` and plugin B requires `>=2.1`. A `2.x` version at or above `2.1.0` meets both requirements.